Among the skills in AWS Core, a Claude marketplace plugin for building, deploying, and operating applications on AWS, are ones to select and operate databases. They span seven engine types: relational, key-value, document, wide-column, graph, time-series, and in-memory. The listing describes both halves of the work, choosing a database and then running it.